**Q: `createSdkMcpServer()` already takes a `tools` list, so I assume my `permission_policy` entry goes in there?**

It doesn't. In the TypeScript Claude Agent SDK, the policy entry belongs in a `tools` array on the config object that `createSdkMcpServer()` returns, not in the `tools` option you pass into that function. Create the server as usual, then spread the returned object and add the array. Here `getTemperature` is a custom tool defined with `tool()` and named `get_temperature`:

```typescript
const weatherServer = createSdkMcpServer({
  name: "weather",
  version: "1.0.0",
  tools: [getTemperature]
});

// in the options passed to query()
mcpServers: {
  weather: {
    ...weatherServer,
    tools: [{ name: "get_temperature", permission_policy: "always_ask" as const }]
  }
}
```

With `always_ask`, `allowedTools` stops approving the tool's calls so they can reach your `canUseTool` callback. The field is TypeScript-only and requires Agent SDK v0.3.301 or later.